The `ttl` key inside a top-level `cache_control` field sets the lifetime of entries written by automatic prompt caching on the Claude Messages API. Without it, the TTL (time to live) is 5 minutes. Setting it to `"1h"` gives a 1-hour TTL, with cache writes priced at 2x the model's base input token price.

```json
{ "cache_control": { "type": "ephemeral", "ttl": "1h" } }
```